A library-catalog migration agent sometimes asks its stronger model for guidance three times in one request. The developer wants an allowance of about 2,000 tokens and plans to divide it, entering 700 so the three consults add up.

That plan runs into two rules of Claude's advisor tool (`advisor_20260301`, beta on the Messages API), through which an executor like Claude Sonnet 5.6 consults an advisor like Claude Opus 5.6. First, `max_tokens` on the tool definition cannot go below 1024. Second, the cap is not a pool: every advisor call receives the full amount independently, so three calls at 1024 can each use 1024.

There is a limit at the top too. A value above the advisor model's own output cap returns a 400 error. Budget per request as the cap multiplied by the number of calls.